Reading only part of a PDF in Claude Code, by having Claude request a page range through the Read tool, depends on an external program that renders the pages. That program is `pdftoppm`, supplied by poppler-utils. Get it with `brew install poppler` or `apt-get install poppler-utils`; where neither command applies, any poppler build that makes `pdftoppm` available on your `PATH` works. If it is missing, the read fails with a message starting `pdftoppm is not installed`.